Choosing the right fix for a rejected agent with web tools depends on which of two problems a self-hosted Claude Managed Agents server found. One problem is an agent that reaches past the server's reading limits, through a domain that isn't allowed or a maximum content size, and the remedy is to bring the agent inside those limits. The other is that web tools are off, which you solve by turning them on or by marking that tool's entry in the agent `"enabled": false`. Read the last part of the `400` message, for example `web_search is turned off`, to tell them apart.